**Moving between directories versus adding one**

Projects that set environment variables per directory with direnv need those variables reloaded after Claude runs `cd`, because Claude's Bash tool doesn't pick up such changes on its own. Claude Code signals each change of working directory through the `CwdChanged` hook event. Attaching an extra working directory partway through a session is a distinct action, done with `/add-dir` or with the SDK's `register_repo_root` control request, and the event it triggers is `DirectoryAdded`.